Employees looking for Claude in the App Store will find two different apps, so an organization that requires Microsoft Intune protection needs to say which one to install. The standard Claude app is the wrong choice in that setting, whether the iPhone or iPad is managed or belongs to the employee. On an Enterprise plan, Intune app-protection policies apply to the managed version, which appears in the App Store as "Claude Intune" and is called Claude for Intune.